**`MCP_DEBUG` and `DEBUG` in the MCP Inspector**

`MCP_DEBUG` and `DEBUG` are the two environment variables that the `mcp-inspector` launcher reads itself. Either one appends the error stack to a top-level `--web` or `--tui` failure. A `--cli` failure is unaffected and always prints its JSON error envelope. The values `0`, `false` and empty count as off, so a leftover `DEBUG=0` produces no stack traces, and `DEBUG` keeps working as the namespace filter of the npm `debug` package. The TUI applies the same rule to both variables for its own top-level failure.